After a successful change to a Managed Agents memory on Amazon Bedrock, the caller receives three identifiers (`id`, `memory_store_id` and `memory_version_id`), two timestamps (`created_at` and `updated_at`), the memory's `path`, and a `type` of `"memory"`. Three more fields concern the text: `content_sha256`, `content_size_bytes` and `content`, the last of which is `null` with `view=basic`. Together these make up the HTTP 200 body of the beta Update a Memory endpoint, `POST /anthropic/v1/memory_stores/{memory_store_id}/memories/{memory_id}`.